A platform lead named Ayesha is asked to lend her team's shared development database for a test run. She hesitates, expecting leftover tables, and starts drafting a cleanup script.

The tests in question are the live Postgres session store tests of the Claude Agent SDK for Python, in `tests/test_example_postgres_session_store.py`. They exercise the `PostgresSessionStore` reference adapter against a real server and handle cleanup themselves. Each run creates a table with a random suffix in its name and issues a `DROP` for it on teardown, so the target database is left clean. Ayesha can skip the script. She provides a connection URL, and her colleague sets it as `SESSION_STORE_POSTGRES_URL`, the environment variable without which the tests skip automatically.